A time-off request can be sent to UKG from within Claude, but nothing is submitted until the user confirms the details. That confirmation step governs the write action of UKG Bryte, the plugin in the Claude marketplace that connects Claude to UKG HR and workforce data. Its listing puts the write capability in these words: "Write: submit time-off requests, only after you confirm the details."